A contractor has been hired to add Claude account login to a real-estate listings portal. Before quoting the job, he is collecting the accounts and access that the client must supply, and he isn't sure whether the client's personal Claude login is enough.

Sign in with Claude, in beta on Claude Platform, sets a requirement on the developer's side. Building it takes a Claude Console organization on the first-party Claude API, the one at `api.anthropic.com`.

The contractor should confirm that the portal's owner has such an organization, and list it as a prerequisite if not. The check belongs before any building starts. With the organization in place and the other setup requirements met, the portal can be registered as an OAuth app to get its client ID.